Two engineers on Lena's data team compared notes: Claude Code asked one of them before running a sandboxed shell command and didn't ask the other. As the administrator, Lena wants the same rules to decide on every machine. The setting to pin is `autoAllowBashIfSandboxed`, whose default differs between Claude Code versions and which a repository's settings could otherwise change. In managed settings, which project files can't override, she writes:

```json
{
  "sandbox": {
    "enabled": true,
    "autoAllowBashIfSandboxed": false
  },
  "permissions": {
    "allow": ["Bash(git *)", "Bash(make lint)"]
  }
}
```

With the value `false`, commands running in the sandbox go through the regular permission flow. The allow rules and the current permission mode determine whether Claude Code asks first, so listed commands such as `make lint` run without a prompt.